Questions about the IHSG/JCI index, the LQ45 index or any stock (saham) listed on the Indonesia Stock Exchange can be put to Claude in Bahasa Indonesia or in plain English once the right connector is added. The connector that makes this claim is Invezgo. Its Claude marketplace listing states that replies are backed by real market data for every IDX-listed stock and index.